**What counts as proof of an uploaded file's contents**

Only two sources confirm that a file delivered to an MCP connector matches what Claude described: a hash the server computes over the bytes, or a SHA-256 computed by the server's storage. Hashes weaker than SHA-256 and values supplied by the client don't count. The result is compared with the file argument's `digest` during the second call of an upload in the experimental MCP extension `io.modelcontextprotocol/files`.